**What carries over when a helper continues**

Sofia maintains an open-source library. In Claude Code she had a helper read through many source files, and she now has a follow-up question for it. She wants to know whether the helper will have the same tools as before and whether all that earlier content must be processed afresh.

Asking Claude to resume the subagent (the assistant that did the reading in its own context window) addresses both points. The resumed run keeps the tool set from where the subagent first ran. It can also keep reading the prompt cache, the cached prompt content that the original run warmed.

```text
Resume that subagent and have it list the deprecated functions it saw
```

Sofia should plan the follow-up around the tools the first run had, since those are the ones the resumed run keeps.